**The six manual checks for Workload Identity Federation**

The manual checks are an ordered procedure for debugging a failed Claude Platform token exchange from the JWT itself:

1. Decode the JWT you sent.
2. Check `iss` against the registered issuer.
3. Check `aud` against the federation rule.
4. Check `sub` and each entry in the rule's `claims` map.
5. Check `exp`, `nbf` and `iat`.
6. Check reachability of the JWKS, the issuer's public signing keys.

The Claude Console's authentication history usually makes these steps unnecessary, so consult it beforehand.